**Repository IDs in `github_access_changes`**

`github_access_changes`, in the Claude Tag Activity Feed event `ccr_agent_proxy_profile_updated`, describes changes to a Bundle's repository access with both names and GitHub IDs. Rely on the IDs, because a name can be out of date. Removed repositories appear only by ID in two cases. The first is a change made with the Claude Tag API (beta, Claude Enterprise only) when the organization stores data outside the US. The second is an organization that uses, might use, or couldn't be checked for a customer-managed encryption key.